After fifteen years of reviewing pull requests line by line, a staff engineer at an insurance company asks a blunt question at a team lunch: with AI writing so much of the software, will people someday stop looking at the code at all?

The authors of Anthropic's December 17, 2026 article "The path to an AI-native SDLC: where and how to start" give a qualified answer: "For some code, probably." Their comparison is assembly language. Few engineers read assembly today, and they say some source code can go the same way. They do not claim this for all code, and they set no general rule. In their words, "There is no one size fits all," and each organization and team should decide based on its own needs. For the staff engineer, that leaves the question of which code to keep reading with his own team.